A startup CTO misses building things, but he can't tell whether the feeling is a passing mood or a sign that his career has reached a new stage. He would like to hear how someone else reasoned it through. In the guest lecture "Back to Individual Contributor (IC)", listed on Anthropic's claude.com site for December 17, 2026, Grab's Ryan Law is to share how he decided that an individual contributor (IC) role, rather than management, was right for this stage of his career. Law, formerly Grab's Head of Engineering, is also to cover what he is still learning about leading as an IC while, in the listing's words, "AI agents fundamentally change how software gets built." The account is a personal one, and the listing says it doesn't represent Anthropic's views.